**Where is the error code when a role update fails?**

*My handler for the Claude API's workspace member update only looks at the HTTP status. Is there something more specific to read?*

There is. The Claude API's Update Workspace Member endpoint, `POST /v1/organizations/workspaces/{workspace_id}/members/{user_id}`, reports its specific error codes in the response body, as the value of `error.details.error_code`. Two codes are listed for it: `workspace_member_limit_exceeded`, with HTTP status 400, and `sandbox_egress_restricted`, with HTTP status 403.

Those two are not the only possible failures. Like any method in the Claude API, this endpoint can also return the general HTTP errors. Have your handler check `error.details.error_code` for the specific codes and keep a fallback branch for the general errors.